Which variant of a Claude app is ahead after several eval rounds, and what change put it there? A useful answer reads like "v4 has the best recall, but v3's prompt tightening traded a little recall for precision and nets the higher overall score". The model running `/claude-api hillclimb` produces such a paragraph from every round's rationale (`vN/change.md`) and aggregate result (`vN/summary.json`), spanning the whole history, and saves it as `narrative.md`.